**The async reference is not a secret**

The reference that the Claude Messages API gives each async tool call is meant only for Claude, yet it isn't hidden. Claude's responses or thinking can include it, and whoever can read those, the application's users among them, can see the value. A piece of text that quotes the reference isn't shown to be a real result by doing so. For risky steps such as a deploy or a refund, the main safeguard is a check in the application's own code.